**I asked our primary owner to tick `read:academy` on last year's admin key. Right request?**

*I figured scopes were editable, and that the key would then cover our second organization too.*

Both assumptions are off. An Enterprise Admin API key that already exists can't have the `read:academy` scope added to it. Ask the primary owner to create a new key in claude.ai with that scope.

The new key also won't span organizations. It reads Claude Academy enrollments (each member's record in each course) only from the organization in which it was created, so your second organization needs a key created there. Each one must be a Claude Enterprise organization without HIPAA readiness enabled. Put the keys in a secrets manager, since they expose members' email addresses and course records.